A podcast transcription service feeds episode transcripts to Claude for show notes. To judge how big each input is, the Java backend divides the character count by four, and nobody on the team trusts the result.

Token counting on the Claude API replaces that estimate. In the Claude Java SDK, `client.messages().countTokens(...)` takes a `MessageCountTokensParams`, built with a model and the messages, and its result exposes the count through `.inputTokens()` as a `long`. The class is imported from `com.anthropic.models.messages`:

```java
import com.anthropic.models.messages.MessageCountTokensParams;

long tokens = client.messages().countTokens(
    MessageCountTokensParams.builder()
        .model("claude-opus-5-6")
        .addUserMessage("Hello")
        .build()
).inputTokens();
```

For the transcription service, the transcript string takes the place of `"Hello"`, and `tokens` then holds the input count for that message on `claude-opus-5-6`.